**Every Claude Managed Agents example I've copied has `model: "claude-opus-5-6"` as plain text. How would I change the speed setting?**

Switch `model` from a string to an object. The `model` field of `agents.create()` takes either form. A bare Claude model ID is enough when you only need to choose the model. The object form carries the ID under `id` and also takes `speed`, `effort` and `inference_geo` (inference geography). In TypeScript, with `speed` being a variable that holds your chosen value:

```ts
const agent = await client.beta.agents.create({
  name: "Triage Agent",
  model: { id: "claude-opus-5-6", speed: speed },
});
```

Add `effort` or `inference_geo` inside that same object when you want to set them. If none of the three matters to you, keep the string.